**Worked example: taking a flu question to PopHIVE**

Suppose an analyst has added the PopHIVE plugin to Claude and wants to know how flu activity in one US state ranks against others.

**Check that the topic is covered.** Flu is one of the respiratory diseases that PopHIVE handles, alongside RSV, COVID and measles. The plugin also answers questions on chronic disease prevalence (diabetes, obesity), injury trends (overdose, firearm, heat illness) and childhood vaccination coverage. A state-level question fits, because the data spans US states and counties.

**Know the tools available.** The plugin gives Claude seven: `get_overview`, `get_current_status`, `get_trend`, `get_map`, `compare`, `get_coverage` and `get_data`.

**Read the answer with its supporting material.** A rank is one of four kinds of result that PopHIVE's Claude marketplace listing says are computed server-side, the others being levels, trends and correlations. The listing says each such result carries caveats and full provenance, which is the account of where the figure originated. The analyst can read both before using the flu rank.

**Consider the inputs.** The listing describes PopHIVE's signals as synthesized from several sources, naming CDC systems, Epic Cosmos, wastewater monitoring and Google Health Trends among them.

**Open the chart.** Each computed result also comes, according to the listing, with a deep link, a direct address for the matching pophive.org chart. Following it takes the analyst to the chart that corresponds to the flu rank.